**Shortening tool output that Claude has already seen**

An agent that truncates earlier tool results to save space is editing history. With preserved thinking on the Claude API, a `thinking` block's `signature` records the conversation that came before it, so an altered `tool_result` no longer matches when the block is replayed. Size limits belong at the moment a tool returns, ahead of the first request that carries the result. If the client has to prune, it may do so only at a declared boundary, computing the prune purely from the growing history. The API names this edit `tool_results_rewritten`, of kind `blocks_modified`.